**How to pull token counts for one API key from the Claude Console**

This procedure uses the Usage page of the Claude Console (platform.claude.com/usage) to see how many tokens a single API key consumed and to save the result as a file. It requires the Developer, Billing, or Admin role.

1. Select the Workspace to view. Choose "All Workspaces" to include every one.
2. Select a model, or choose "All Models" if the key's total across models is what matters.
3. Choose the month of interest. The period can be narrowed to a specific month and day.
4. Select the API key. The alternative is to view data for all keys.

After these selections, the chart and the statistics update to match them. The chart shows input and output token counts, and the statistics give the total input tokens and total output tokens for the chosen filters. Those two totals are the key's consumption for the period.

If one bar stands out, click into it. The Usage page organizes data by model, date/time, and API key, and clicking the bars of the bar chart reveals hour and minute granularity, which shows when a burst of traffic happened.

To keep the numbers, use the export button, which downloads a CSV file of the displayed data for further analysis or reporting. Set the filters first, since the export contains the data on display. The Console's Cost page has an export button as well, which downloads cost data as a CSV file.